**Getting JSON from a workflow subagent, and a shape that fails early**

To receive structured JSON rather than prose from a subagent in a Claude Code dynamic workflow, the JavaScript script describes the desired shape. That shape must be self-consistent. This one demands `files` while forbidding it:

```javascript
await agent('List every .ts file under src/routes/.', {
  schema: { type: 'object', required: ['files'], properties: {}, additionalProperties: false },
})
```

A provable contradiction like this is caught up front: no subagent launches, and the call's error names the conflict. Both the JSON output and the pre-start check come from passing the `schema` option to `agent()`.